Anthropic's verification programs, such as the Cyber Verification Program, control entry to limited-access Claude models. Only an organization verified through one of these programs can use such a model. To request access, the organization applies to whichever program covers its use case. The models listed with limited availability are Claude Mythos 5.2, Claude Mythos 5.1 and Claude Mythos 5.